**Code review: a knowledge graph extraction loop in Python**

The patch under review called Claude once per document, pulled JSON out of the reply with a regular expression, and let one API failure stop the whole batch. The comments below bring it in line with the Claude Cookbook knowledge graph guide, which uses the Anthropic Python SDK.

**Drop the regex.** Use structured outputs: pass a Pydantic model to `client.messages.parse()`, and the response is guaranteed to validate against it. The JSON decode handling and the `isinstance` checks can be deleted. Below, `ExtractedGraph` is the Pydantic model holding the `entities` and `relations` lists.

```python
EXTRACTION_MODEL = "claude-haiku-5-5"

def extract(text: str) -> ExtractedGraph:
    response = client.messages.parse(
        model=EXTRACTION_MODEL,
        max_tokens=4096,
        messages=[{"role": "user", "content": EXTRACTION_PROMPT.format(text=text)}],
        output_format=ExtractedGraph,
    )
    return response.parsed_output
```

**Tighten the prompt.** `EXTRACTION_PROMPT` should put the text inside tags and state what counts as an entity, a predicate and a relation.

```python
EXTRACTION_PROMPT = """Extract a knowledge graph from the document below.
<document>
{text}
</document>
Guidelines:
- Extract only entities that are central to what this document is about — skip incidental mentions.
- For each entity, write a one-sentence description grounded in this document. These descriptions are used later to disambiguate entities with similar names.
- Predicates should be short verb phrases ("commanded", "launched from", "part of").
- Every relation must connect two entities you extracted."""
```

**Fail per document.** Catch `anthropic.APIError` inside the loop, report the skipped title and continue with the next document.

**Keep provenance.** Convert each entity and relation with `model_dump()` and add a `source_doc` field, so that every record names the document it came from.

```python
raw_entities = []
raw_relations = []
for doc in documents:
    try:
        result = extract(doc["text"])
    except anthropic.APIError as e:
        print(f"Skipping {doc['title']}: {e}")
        continue
    for ent in result.entities:
        raw_entities.append({**ent.model_dump(), "source_doc": doc["title"]})
    for rel in result.relations:
        raw_relations.append({**rel.model_dump(), "source_doc": doc["title"]})
```